**Q: How do I make Claude Desktop stop copying a resumed SSH session? Will our retention setting clean it up?**

Have the user delete the session in Claude Desktop. For a Claude Code session resumed with `/resume` from a Linux or macOS SSH host on Amazon Bedrock (Claude Desktop 6.28899.6 or later), deleting it stops the copying and removes the copy from the device. The host's file stays, including the turns that Claude Desktop added.

Automatic deletion with `codeSessionRetentionDays` won't do this by itself: it leaves both the session and the device's copy in place. To have it cover them, also set `codeSessionRetentionIncludeSshAndWsl` to `true`.